If you named a Claude Enterprise MCP tunnel install `tunnel-b`, the removal commands need editing, because they are written for an install called `mcp-tunnel`. On Helm, the Secret listing becomes:

```bash
kubectl -n tunnel-b get secrets
```

Make the same swap in every step for that install, linked documentation pages included. Unless a step says otherwise, Helm commands use `values.yaml`, and Docker Compose commands run in the install's deployment directory. The value you substitute is the install name.